**Q: I noticed `build_wheel.py --cli-version` in claude-agent-sdk-python ignores the pinned version entirely. That's a bug I should report, isn't it?**

No, it is deliberate. Normally `build_wheel.py` reads the CLI version pinned in `_cli_version.py` before chaining into `download_cli.py`. Passing `--cli-version <v>` skips that pin. The repository's `verify` skill, at `.claude/skills/verify/SKILL.md`, describes the option as an "intentional escape hatch" and notes that the release workflow does not use it. When you are verifying changes to the build scripts, the bypass is therefore expected behaviour. To test how the pin itself is read and validated, leave the option off and run `build_wheel.py --skip-sdist` in the skill's offline sandbox.